**How long an MCP tool call may run in Claude**

Each tool call gets 240 seconds when Claude uses an MCP (Model Context Protocol) server from claude.ai or Claude Desktop. Developers building a connector design their tools to respond inside that window. Claude Code treats duration differently, because its timeout can be configured. The name that controls the tool call timeout in Claude Code is `MCP_TOOL_TIMEOUT`.